A lawyer who wants Claude Cowork's redlines to appear as tracked changes inside the Word document, saved to SharePoint, should add the Microsoft 365 connector. When the need is instead for Claude to see the incoming draft along with earlier redlines and the precedent library held in a matter workspace, the connector to add is iManage. A user adds a connector for every tool that the review should use.